**Why a valid Project in a lower settings file was passed over**

Suppose Claude Code falls back to the organization's default claude.ai Project for usage reports even though one of your settings files holds a correct Project ID. The cause can be a bad value in a file with higher precedence. Once the top file that sets the key turns out to contain an invalid Project ID, all files below it are skipped and the `attributionProjectPolicy` default is next in line. Correct the `attributionProject` entry in that higher file.